A Windows administrator supports developers who reach Claude Code through Bedrock. After an update, one developer notices that Claude Code has a PowerShell tool available, and the administrator wants to know how to turn it off or keep the machine's script execution policy in force.

Claude Code 2.1.143 made two changes here. The PowerShell tool became enabled by default on Windows for Bedrock, Vertex and Foundry users, and the tool began passing `-ExecutionPolicy Bypass`. Each change has its own opt-out environment variable:

```
CLAUDE_CODE_USE_POWERSHELL_TOOL=0
CLAUDE_CODE_POWERSHELL_RESPECT_EXECUTION_POLICY=1
```

The first opts out of the PowerShell tool. The second opts out of the bypass flag. The administrator sets whichever variable matches the goal.